**Q: We need Claude Managed Agents to review several hundred documents, which feels like too much for one agent. What feature handles that, and how is it switched on?**

Dynamic workflows fit this. They suit any job that uses more than one agent or has many pieces: reviewing hundreds of documents, cross-checking many sources, or repeating the same step across many items. Setup has two parts. First, add this to the agent config:

```yaml
multiagent:
  type: "multiagent_20261001"
  workflows:
    type: "enabled"
```

Second, add a line to the system prompt saying which kinds of tasks call for a workflow run, which in your case would name bulk document review. Every agent in a run uses tokens, so give the session a budget too.